A game studio generates character dialogue through Claude Platform on AWS. Its backend developer has read a colleague's notes on getting a record of Anthropic staff viewing prompts, but the notes were written for Claude Platform used directly and list three triggers.

On Claude Platform on AWS there are two. Access Transparency, which records each time someone at Anthropic views an organization's data, turns on for a single workspace when the studio does either of these:

* Turns on Enterprise Frontier Safeguards (EFS) for that workspace. EFS lets an organization bring its own storage and do its own review.
* Attaches a customer-managed key to that workspace.

Turning off Anthropic Human Review isn't a separate trigger here, and on this platform EFS is the only way to turn that review off. The studio makes the change for each workspace it wants recorded.